**Image limits and the beta computer toolset**

Image limits are enforced by the Claude API, which rejects any image over the model's limits, and the rejection ends a computer toolset run. Anthropic's Python and TypeScript SDKs never read or resize an image, so the driver scales every `screenshot` and `zoom` result itself. Long runs add a second constraint: one request can come to hold more than 20 images, and the API then applies a stricter limit to each of them.